Keeping Anthropic credentials and cloud provider credentials out of the environments of Claude Code's subprocesses became a one-variable option in release 2.1.83. The removal applies to the environments given to MCP stdio servers, to hooks, and to the Bash tool. To turn it on in Anthropic's terminal coding tool, set this environment variable:

```bash
CLAUDE_CODE_SUBPROCESS_ENV_SCRUB=1
```